Stable coverage in the Compliance API session endpoints, which serve Claude Enterprise organizations, extends to Cowork (local and remote sessions), Claude Code, and Claude for Microsoft 365. The remaining `product_surface` product identifiers are in beta: `claude_science` for the Claude Science desktop app, `claude_in_chrome`, `claude_tag`, `claude_projects`, and the Google add-in values `office_agents/google_docs`, `office_agents/google_sheets` and `office_agents/google_slides`.